**The `anthropic-version` header on Get Per-User Token Usage**

`anthropic-version` is an optional string header on the Claude API's Get Per-User Token Usage endpoint, `GET /v1/organizations/analytics/user_usage_report`. Anthropic's example request includes it with the value `2026-10-21`:

```bash
-H 'anthropic-version: 2026-10-21'
```

The endpoint itself is a legacy report for organizations on a Claude Enterprise plan and requires an API key with the `read:analytics` scope. New integrations belong on `GET /v1/organizations/analytics/usage` instead.